Nadia, a journalist who scripts her own research tools, wants to move her summarizing job to claude-sonnet-5 and have it fetch web pages using the tool version dated 20260318. The newsroom server has a build of Anthropic's command-line tool from early June 2026, and she must tell the IT desk which version to install.

She should ask for `ant` CLI 1.13.0 or later. Version 1.13.0, released on 2026-06-30, added API support for the claude-sonnet-5 model. It also added API support for the 20260318 web fetch and support tools, so one upgrade handles both the model and the tools. The early-June builds, 1.11.0 and 1.12.0 (both 2026-06-09), came before either addition. Naming the version number in her ticket is the clearest request, because 1.14.0 shares the 2026-06-30 release date.